Documentation time, analysis speed and submission quality are the areas in which Anthropic's life sciences playbook reports measured outcomes for customers. Four organizations are featured with before-and-after numbers, and each example also sets out the organization's challenge and what it built on Claude. These customer examples make up "Real results," part four of The Enterprise AI Transformation Guide for Life Sciences.